Whether minutes are drafted against practice-wide context or a single matter depends on one setting, `Enabled`, under `## Matter workspaces` in the practice-level CLAUDE.md. In-house users have `✗` by default, so only practice-level context applies to them. With the setting enabled and no active matter, the user is asked: "Which matter is this for? Run `/corporate-legal:matter-workspace switch <slug>` or say `practice-level`." That check is written into the board-minutes skill of Anthropic's corporate-legal plugin.